# OAuth sign-in for plugin servers in Claude Desktop on 3P

OAuth sign-in to a plugin's remote MCP server happens twice per user in Claude Desktop on 3P. One sign-in is for **Code**, and a separate one is for the rest of the app. The starting point is identical in each place: open **Plugins**, select the plugin, and locate the row for the server under **Connectors**.